The Claude Cookbook tutorial "How to build a RAG system using Claude and MongoDB" (March 6, 2024) lists three credentials as prerequisites. A Claude API key is needed for the Claude models that generate the answers. A VoyageAI API key is needed for the VoyageAI embedding models. A Hugging Face access token authorizes the download of the Parquet files that hold the tech news dataset. Access tokens can be created or copied from the Hugging Face platform.